Build commands, coding guidelines and patterns particular to one project are the kinds of information Claude should follow while working in that codebase. Claude Code collects them into a generated file, CLAUDE.md, produced by the `/init` command after it scans the project. A developer who cares most about certain areas of the code can include special directions along with `/init` so that Claude concentrates on those areas.